Two matching scores and one collapse came out of re-running a chosen Claude configuration three times: 11 of 20, then 6, then 11 again. The same setup had earned 11 of 20 when an eval-driven cost search on a frontier-hard workload selected it as the cheapest passing option. Because the team had registered its acceptance criteria before these fresh runs, the spread could be judged against a fixed bar, and it fell short of the confirm's stability clause.